**Where do the error classes live in Claude's TypeScript SDK, and which one covers the most?**

They are properties of `Anthropic`, so you write `Anthropic.APIError` or `Anthropic.InternalServerError`.

`APIError` is the wide one. It covers error responses, error events inside a stream, client timeouts, and connection failures before a response arrives. A connection that drops in mid-stream is the exception it doesn't cover.

`InternalServerError` matches every 5xx, such as 500, 504, and 529. For a status with no dedicated class, 402 for example, use `APIError` and compare its `status` property. Test the narrower class first. `callClaude` is your own function:

```typescript
try {
  await callClaude();
} catch (err) {
  if (err instanceof Anthropic.InternalServerError) {
    // any 5xx
  } else if (err instanceof Anthropic.APIError && err.status === 402) {
    // billing problem
  } else {
    throw err;
  }
}
```